**Undoing a trial connection**

After an afternoon of experimenting, game developer Anton is finished with the docs search service he attached to Claude Code. He plans to dig through configuration files and delete the entry by hand.

A command does the job for him. The service is an MCP server, a provider of extra tools over the Model Context Protocol, and `claude mcp remove <name>` removes it from Claude Code. The name is whatever Anton chose when adding the server, in this case `claude-code-docs`:

```bash
claude mcp remove claude-code-docs
```

Claude Code confirms with this message:

```text
Removed MCP server "claude-code-docs" from local config
```

A `File modified:` line accompanies it and shows which file was updated. Removal is optional, but it frees the space that the server's tool names and instructions would otherwise occupy in Claude's context window in every session.